**Pairing session: rolling out a new agent version to an hourly monitor**

Two engineers maintain an hourly monitor built as a scheduled deployment in Claude Managed Agents (beta, `managed-agents-2026-04-01`), using the Python SDK. The deployment creates an agent session whenever its cron schedule fires and logs each attempt as a deployment run.

**Ines:** I changed the agent this morning, but the noon run still shows the old version.

**Tomas:** That's normal. A deployment holds on to its agent version when the agent is edited. Update the deployment and send the same agent ID in `agent`, and it moves to the latest one.

**Ines:** Done. Must I wait an hour to check it?

**Tomas:** Trigger it by hand:

```python
client.beta.deployments.run(deployment.id)
```

That maps to `POST /v1/deployments/{deployment_id}/run`. The session starts right away, and the run has `trigger_context.type: "manual"`. It's meant for testing before you rely on the schedule, and it works on a paused deployment too.

**Ines:** The history also has a `session_rate_limited_error` from 3 PM yesterday. Should a retry have followed?

**Tomas:** No retry happens. The rate-limited trigger is recorded immediately, and the 4 PM occurrence was simply the next attempt. Rate limits on API calls made inside a session are a separate matter, and the session handles those itself.

**Ines:** What about the `session_creation_rejected_error` entries?

**Tomas:** We created this deployment with `async_tools: {type: "enabled"}`, which gives each session async tools and changes how a client answers tool calls. A run that can't have them fails with that error, and the deployment isn't paused. If those failures keep coming, we update the deployment with `async_tools: {type: "disabled"}`.